A lab manager wants a daily summary of an equipment installation that her researchers can skim in seconds. Her first draft of the request says only "post an update every day", and she would like each post laid out like the one before.

When scheduling a recurring digest with Claude Tag in Slack, the way to get that is to name the format in the prompt. Listing the sections makes every digest come back in the same readable shape. This prompt names three:

```text
@Claude every weekday at 5pm, post a project digest: what moved today, what's blocked, and what hasn't been touched in three days.
```

She pastes it in the project channel, and each weekday digest follows that order of moved, blocked, and untouched work.